An agent built on the Claude API might mix a custom `search_database` tool, a server tool and the computer use toolset. Only the custom tool in that mix can be given sample inputs, since it is user-defined. An Anthropic-defined client tool would qualify as well, while server tools, the computer use toolset and the browser use toolset are excluded. These limits apply to `input_examples`, the tool definition field that demonstrates calls to Claude.